`anthropic-workspace-id` is a header carried on Claude API responses. Its value names the workspace that the request resolved to. Anthropic noted the header in its changelog entry of August 11, 2026, as an item separate from that entry's main subject, the Compliance API beta for transcripts of Cowork and Claude Code sessions on users' machines.